The Claude for Open Source Program, Anthropic's offer of 6 months of free Claude Max 20x to open-source contributors, includes a category called critical infrastructure. It applies to a maintainer when any repo they maintain has an OpenSSF criticality score of 0.4 or above. Maintainers who meet that score on even one repo are among the people Anthropic says should apply.